Download Plugin Version Archive is an endpoint of Anthropic's Plugins API, which is available to Claude Enterprise organizations only. Its route is:

```
GET /v1/organizations/plugins/{plugin_id}/versions/{version}/content
```

A call returns the `.zip` archive of one specific plugin version, exactly as it was stored. When the Plugin comes from a member's personal plugin marketplace, the download can be recorded on the Compliance API activity feed.